**Carrying partial output into a credited retry after a refusal**

Output that streamed before a refusal can be included in the retry, provided the Claude beta Messages API request neither sets `output_format` nor forces `tool_choice`. The partial text and the paired server-tool blocks go into exactly one extra `assistant` message at the end of the otherwise unchanged body, and the final text block must lose any trailing whitespace first. Sent together with the `fallback_credit_token` from the refusal's `stop_details`, this is called the appended-assistant form of redemption.

```json
{"role": "assistant", "content": "<partial text, trailing whitespace removed>"}
```